An IT administrator, Oyelaran, has two freshly uploaded packages of instructions for Claude Tag. One covers the company's style rules, which everyone in Slack should get. The other covers a monitoring tool that only the infrastructure channels use. He needs a different reach for each.

Both are plugins, packages of skills, and an uploaded plugin isn't attached anywhere until an admin attaches it. There are two ways to do that. For the monitoring plugin, he opens the infrastructure bundle's page, selects **Add**, then **Plugin**, and picks it. Bundles are listed on the **Bundles** tab under **Claude's access**, and a bundle's plugins apply wherever the bundle applies. For the style plugin, he goes to the **Skills and plugins** tab under **Claude's access** and adds it for all of Slack.